**Two decisions Rocket faced about models**

Rocket generates complete websites from one prompt and was built on Claude Sonnet 4 from the beginning. Anthropic's case study describes two choices the company made about which models would do its work.

**Decision 1: change models for better design, or stay with Claude?**

Users said Rocket's designs looked outdated, and the team considered a different model for design generation. It stayed because of what it had already seen in Claude's output. CEO Vishal Virani gave the reasoning: "The code quality is up to the mark, very low hallucination—we didn't want to compromise on our solutioning depth by switching to another model."

Staying meant that better design had to come from engineering. Rocket's engineers adjusted system prompts, context layers and research inputs over hundreds of experiments aimed at high-quality visual output from Claude Sonnet 4.5. According to the case study, creative, animated and media-rich designs that needed zero iterations followed within weeks.

**Decision 2: let users pick the model, or pick for them?**

Rocket kept this choice for itself. In Virani's words, "Instead of giving a choice of model to the user and increasing the cost, we decided to use a combination of multiple models for different purposes to optimize cost and speed." Deepak Dhanak, co-founder and COO, supplied the premise: "Not every model is good at everything." He said that thousands of experiments led Rocket to become a deterministic platform, one that holds an opinion about which model to use and when.